**What is the `client-letter` skill in Anthropic's law school clinic plugin actually for?**

It handles the routine mail that a clinic sends again and again. The skill belongs to the legal-clinic plugin, titled "Claude for Law School Clinics", in Anthropic's GitHub repository anthropics/claude-for-legal. Working from templates, it produces appointment confirmations, requests for documents and short updates of the "we filed it" kind. Typical messages are "your appointment is Tuesday at 2pm," "please bring your lease," and "we filed your answer." The aim is to spare clinic students from retyping the same letter week after week. Its scope stops at routine correspondence, and it is explicitly not a tool for giving a client substantive advice.